The developer of an internal coding assistant gets a ticket: a colleague's long-running agent conversation lost its sandbox partway through the day. He needs to know what will happen when the colleague types again.

His team runs Claude Managed Agents self-hosted sandboxes on a Kubernetes cluster, one gVisor pod per session. A session token there has a limited life, and the server drops a sandbox that is still running a session at the moment its token expires. Once that has happened, the session's next message queues new work. So when expiry is the cause of the lost sandbox, the developer can tell his colleague to send another message in the same session, and that message is what puts new work in the queue.